Recalculating the formula values in a spreadsheet requires LibreOffice in the Excel demo of Anthropic's claude-agent-sdk-demos repository. Claude is told that it may assume the program is installed, and configuration happens automatically on first run. The tool that does this is `recalc.py`, a script included with the demo's `xlsx` skill. From the agent folder it is called with a file and an optional timeout:

```bash
python .claude/skills/xlsx/recalc.py <excel_file> [timeout_seconds]
```